**Q: What's inside an MCP Server? Just tools?**

Tools are one of three things. A Model Context Protocol (MCP) server contains tools, prompts, and resources. Tools tend to get the attention because they replace code you would otherwise write so that Claude can act on an outside service: each tool is a schema together with a function, such as a `get_repos` tool in a GitHub MCP Server. Prompts and resources live in the MCP Server alongside them. When your own server connects as an MCP Client to two MCP Servers, each of the two holds its own tools, prompts, and resources and calls an outside service.